**Q: I've been reading up on Claude Code hooks and I'm puzzled about how a lint script knows which file was just edited. What does the plugin-dev example actually do?**

The example is check-quality.sh, shown with the Code Quality Checks pattern in "Common Hook Patterns", a reference in Anthropic's plugin-dev plugin. The script reads its input with `input=$(cat)` and pipes it through `jq -r '.tool_input.file_path'` to extract the edited path. It then tests the extension. Only for files ending in .js or .ts does it run `npx eslint "$file_path" 2>&1 || true`. Files with any other extension are not linted.

```bash
#!/bin/bash
input=$(cat)
file_path=$(echo "$input" | jq -r '.tool_input.file_path')

# Run linter if applicable
if [[ "$file_path" == *.js ]] || [[ "$file_path" == *.ts ]]; then
  npx eslint "$file_path" 2>&1 || true
fi
```